For memory store requests in Claude Managed Agents, `agent-memory-2026-07-22` serves three platforms and `managed-agents-2026-04-01` serves one. Memory stores are a beta feature that lets an agent carry information across sessions.

| Platform | Beta header on memory store requests |
| --- | --- |
| Claude API | `agent-memory-2026-07-22` |
| Claude Platform on AWS | `agent-memory-2026-07-22` |
| Claude Models on Google Cloud (Anthropic managed) | `agent-memory-2026-07-22` |
| Amazon Bedrock | `managed-agents-2026-04-01` |

On the first three platforms, sending both headers on one memory store call returns a 400 error. On Amazon Bedrock, `agent-memory-2026-07-22` should not be sent.